Once a Slack channel has been approved for Claude, an organization on the Enterprise plan activates Claude there from that channel's own page. Look for the channel on the **Channels** tab under **Claude's access** in the Claude Tag admin settings, and set it up if it doesn't appear in the list. Then open its page and turn on the switch labeled **Enable Claude Tag in this channel**.